**Our developers keep getting `Cloud gateway session expired` in Claude Code on a regular cycle. The Claude apps gateway log mentions `invalid_token`. What's failing?**

If the cycle matches `session.ttl_hours`, look for this line:

```
refresh failed request_id=<id>: invalid_token (…) (at userinfo_no_id_token, …)
```

It means the identity provider (IdP) accepted the refresh token but returned no id_token with it. The Claude apps gateway then asked the IdP's userinfo endpoint for the user's claims, and the IdP rejected the refreshed access token there. The gateway answers `temporarily_unavailable`, so Claude Code keeps the refresh token but can't renew the session. Gateway versions before v2.1.260 log the same line without the `(at …)` detail.